**Why is parsedOutput() null after streaming from Claude in PHP?**

*Q: I have a `Person` class that is a `StructuredOutputModel`. After streaming with the Claude PHP SDK and collecting events with `MessageAccumulator`, `parsedOutput()` gives me `null`. Did I break something, and how do I get my object?*

Nothing is broken. On a message assembled by `MessageAccumulator` (the SDK helper that builds the final message from stream events), `parsedOutput()` is `null`. Build the object yourself from the message's text block: decode the block's text into an array with `json_decode`, then hand the array to your model's `fromArray`:

```php
$person = Person::fromArray(json_decode($block->text, true));
```

Here `$block` is the text block of the accumulated message, and `Person` is your `StructuredOutputModel` class.